**Choosing a value for `NUDGE_TURN`**

`NUDGE_TURN` sets the assistant turn before which an application reminds its executor model to call the advisor in Claude's beta advisor tool. Pick it from data: run the workload without any nudge and record when the first advisor call occurs. If the executor already calls reliably, typically starting at turn N, use a value greater than N.

```python
# Unnudged runs show reliable advisor calls starting at turn 5
NUDGE_TURN = 6
```

The constant lives in application code, following Anthropic's Python example, where the default is 2. Too low a value risks a call before the executor has gathered context.